**What counts toward the size cap on a span**

Amara builds a research agent whose search tool returns very long results. Her administrator has capped the size of the trace data that the Claude API exports, and she wonders whether the cap touches only the model's text or her tool results as well.

It touches both. The cap is `traces.max_content_bytes` on a telemetry destination, the beta Claude API object that registers an OpenTelemetry endpoint for an organization. For this limit, "content" in an exported span means:

- model prompts and responses
- tool inputs and outputs

Amara's long search results are tool outputs, so they count as content. When a span's content is longer than the limit, the API shortens it to that size before delivery. This happens only while `traces.content_mode` is `content`. With `max_content_bytes` set to `null`, only the API's maximum applies.